A general counsel reviewing a matter timeline notices that it holds more than dated events: a note says a claim may be time-barred, and another line explains why a particular meeting matters legally. He asks whether those statements are labeled as carefully as the events are.

Under the `/chronology` skill in Anthropic's litigation-legal plugin, they must be. Provenance tags, which show where a statement came from, apply to every assertion about the law. That includes the Gaps section, the Key events section, the Theory tie lines, and any statute of limitations, tolling event, filing deadline, discovery cutoff or privilege determination. The timeline comes from documents, but these parts are legal analysis written from model knowledge unless sourced. A "key event" line that characterizes a fact's legal significance counts as analysis and needs a tag as well.